Mei writes small automations around Claude Code. One is a hook script that runs when Claude or a subagent stops, and she wants it to know about work still going on in the background. The other is her status line, where she would like to see the current repository and pull request.

Claude Code 2.1.145 gave her the inputs for both. The input passed to Stop and SubagentStop hooks gained two fields, `background_tasks` and `session_crons`, which her script can read when it fires. The JSON input that Claude Code sends to a status line command also began including GitHub repo and PR information. That information appears only when it is detected, so Mei's status line script should handle the case where it is absent.